**Watching several event sources by polling in MCP**

Suppose an MCP client wants to follow three different things through polling, for example `email.received` with three different `from` filters. It needs three separate poll loops, because SEP-3415 (the MCP Events extension, Final status, created 2026-10-05) does not batch subscriptions into one call. A subscription means an event name together with its arguments, and the polling method, `events/poll`, accepts only one of them per request.